"Privacy choices" is the control on anthropic.com for managing how and when personal data is shared or used; it is reached through "Terms and policies > Privacy choices" in the site footer. On claude.ai, the counterpart is "Settings > Help > Your privacy choices" in the overflow menu. Enabling global privacy controls in the browser is a third method. Anthropic's necessary cookies, which supply basic functionality such as authentication and security, cannot be refused.